**Exceptions, not errors, in the PHP SDK**

The Anthropic PHP SDK uses the term "exceptions" for what its earliest release called errors. The rename was a breaking change made on 2025-08-27, and it arrived in version 0.2.0. The later naming can be seen in `APIStatusException`, which received an error type field in version 0.9.0 on 2026-04-01.